**Who looks after an Agent Skill over time, Anthropic or us?** *I'm estimating upkeep before our team commits to using Skills with the Claude API.*

That depends on where the Skill comes from. The pre-built Skills (`pptx`, `xlsx`, `docx`, and `pdf`) are built and maintained by Anthropic, and they are available to all users. Custom Skills are your responsibility: you upload them and manage them through the Skills API, and they are private to your workspace. For the estimate, a slide-deck feature built on `pptx` relies on a Skill that Anthropic maintains, while a Skill holding your own report templates is one your team uploads and manages.